**I read that Claude Code can jump to definitions and spot type errors after it edits a file. That works out of the box, right?**

Not by itself: these abilities require code intelligence plugins. They belong to code intelligence, one of the five categories of Claude Code's built-in tools alongside file operations, search, execution and web.

With the plugins in place, Claude can do three things in this category. It sees type errors and warnings after edits, it jumps to definitions, and it finds references. If you expected Claude to notice type errors following its edits in this way and it doesn't seem to, check whether you have code intelligence plugins set up.